A mathematics-proof exploration tool runs on Claude Opus 5.6 with long sessions summarized automatically. It offers a standard mode, and the developer is adding a deep mode that raises the effort level to `max`. He wonders whether one output limit can serve both.

Threshold compaction, a beta Messages API feature (header `compact-2026-01-12`, edit type `compact_20260112`), counts its summary against the request's `max_tokens`, and Claude Opus 5.6 writes long summaries. The guidance for that model has two tiers:

- Set `max_tokens` to at least 16,000 in general.
- At the `xhigh` or `max` effort level, set it to at least 64,000 and stream the response.

A standard mode below `xhigh` can use 16,000, but the deep mode needs 64,000 or more, with streaming. A limit that is too low can leave the summary cut off or missing, and the API returns no error when that happens.